**Q: SSO and group-based limits in Claude for Government: how do they work?**

Agencies connect their own identity provider to Claude for Government, Anthropic's platform for federal and state agencies, for single sign-on (SSO). Setup is self-serve and takes place in the admin portal. Group-based limits come from SCIM group mappings. SCIM (System for Cross-domain Identity Management) is a standard for provisioning users and groups from an identity system. In Claude for Government those mappings set three things for each seat tier: rate limits, dollar caps and allowed models. Seat tiers define limits only, since Claude for Government bills for usage and has no seat fees.